**A failed run that takes the script down**

Wen writes Python scripts for a data team. One agent run failed partway, an exception ended the script, and she assumed the record of what it spent was gone.

A single-shot `query()` call in the Claude Agent SDK yields its error result first and then raises in Python, or throws in TypeScript. Code that reads cost inside the loop has therefore already seen that result. Wen wraps the loop in try/except (try/catch in TypeScript):

```python
from claude_agent_sdk import query, ResultMessage
import asyncio


async def main():
    try:
        async for message in query(prompt="Summarize this project"):
            if isinstance(message, ResultMessage):
                print(f"Running total: ${message.total_cost_usd or 0}")
    except Exception as error:
        print(f"Session ended with an error: {error}")


asyncio.run(main())
```

Connection or process failures are the exception: they yield no result message, so the `ResultMessage` branch has nothing to print for that failure. The `or 0` handles Python's optional typing of `total_cost_usd`, which is an estimate.